**`s3:PutObject`, `s3:GetObjectVersion`, and other add-on permissions**

`s3:PutObject` on `review-responses/*`, combined with `kms:GenerateDataKey` on the key, lets a user write responses in an Amazon S3 bucket for Enterprise Frontier Safeguards (EFS, beta). `s3:GetObjectVersion` and `s3:ListBucketVersions` open a file's earlier versions and should be limited to `transcripts/`, `review-cases/`, `review-responses/`, `review-summaries/`, and `review-notices/`. Both pairs add to basic read access. Use the bucket's default encryption for responses, since Anthropic can't read one under another KMS key.